An animation studio reaches its render-queue tools from Claude through a Kubernetes cluster in one city and is standing up a second cluster elsewhere. The developer intends to reuse the first cluster's settings unchanged, defaults included.

That would overshoot a limit in Claude Enterprise. All installs of one MCP tunnel may total at most three tunnel clients, one for each pod or host, and the Helm chart's `gateway.replicaCount` is 2 by default. Two clusters at the default make four. She has to choose `gateway.replicaCount` for each cluster so that the sum stays at three or below, for example 2 in the existing cluster and 1 in the new one. If she instead lowers the existing cluster to 1 and gives the new one 2, she must apply that change in the existing cluster, as in every existing cluster whose count changes.